**Code review: a feature flag for async tools in Claude Managed Agents (Python)**

The pull request enables async tools, which let a Managed Agents agent keep working and reply to messages while its tool calls run. The new create call is:

```python
session = client.beta.sessions.create(
    agent=AGENT_ID,
    environment_id=ENVIRONMENT_ID,
    async_tools={"type": "enabled"},
)
```

**Comment 1, approved.** This is the right shape and the right place. The `async_tools` field goes on the call that creates the session.

**Comment 2, change requested.** The description says that when the flag is off, the request will carry `null` for `async_tools`. The API answers `null` with a 400. Drop the field from the request instead, because an omitted field is read as `{"type": "disabled"}`.

**Comment 3, change requested.** The follow-up ticket plans to switch live sessions over when someone flips the flag. That can't be built. The setting is fixed at creation, and a session update can neither enable nor disable it. The flag can only affect sessions created after the flip.

**Comment 4, change requested.** Nothing handles a refused create. A 400 whose `error.details.error_code` is `"async_tools_unsupported"` means that a model lacks support, or that async tools aren't offered to this caller or for this session's configuration. Repeat the create with no `async_tools` field, and tell the user that the session runs without them.

**Comment 5, blocking.** The lockfile pins an old SDK release. Older SDK versions and older versions of the `ant` CLI have no `async_tools` field, so move to the latest. If `EnvironmentWorker` or the session tool runner is what serves this project's tool calls, upgrade it before the flag goes on.